Whether thinking from an earlier assistant turn still takes up context space depends on the Claude model. On some models the Claude API keeps those thinking blocks by default, and they count toward the context window just as other input tokens do. That group consists of Claude Haiku 5.5; Claude Fable 5, Fable 5.1, and Fable 5.2; Claude Mythos Preview, Mythos 5, Mythos 5.1, and Mythos 5.2; Sonnet models from Claude Sonnet 4.6 onward; and Opus models from Claude Opus 4.5 onward.